**When a Claude Code allow list seems to be ignored**

An allow list that Claude Code doesn't honor calls for a look in two places: the local settings files and the global `~/.claude/settings.json`. Wildcards deserve suspicion too, since an entry such as `"Bash(atlassian-api:*)"` is expected to work yet sometimes has to match the command exactly. Permissions can also be accumulated step by step with the option "Yes, and don't ask again for similar commands". The mechanism underneath all of this is pattern matching, defined in `.claude/settings.json` or `settings.local.json`.